**I'm done experimenting. How do I switch Code Mode off in Claude Code? I may have set it in more than one place.**

You have two ways to disable the experimental Code Mode feature. The first is to delete `CLAUDE_CODE_EXPERIMENTAL_CODE_MODE` everywhere it might be set: your shell, `~/.claude/settings.json`, and any file you pass with `--settings`. Then start a new session.

The second suits your case better, since you're unsure where it lives. Keep the variable and change its value to `0` in any one of those places, such as your user settings:

```json
{
  "env": {
    "CLAUDE_CODE_EXPERIMENTAL_CODE_MODE": "0"
  }
}
```

A single `0` wins, so Code Mode remains off even if another location still has `1`.